**Q: Customer stories. Which skill in Content Writer Skills - Automations.app, and what does it produce?**

The skill is content-case-study-writer, one of the 16 Agent Skills in the Content Writer Skills - Automations.app plugin listed in the Claude marketplace. The listing says it drafts evidence-backed customer stories. Those drafts include permission-aware quotes, a before/after scope, attribution, and transparent limitations. In other words, the draft is tied to evidence, takes account of permission when it quotes someone, sets the scope of the before-and-after comparison, and is open about its limitations.